Amara is building her own MCP client for a data team and needs to know which headers to attach when it runs a database tool. So far it posts only the JSON body.

For a `tools/call` request over the Model Context Protocol (MCP) Streamable HTTP transport, version 2026-07-28, the client MUST:

1. Pull the standard header values from the body, such as `method`, `params.name` and `params.uri`.
2. Add `Mcp-Method` and, where applicable, `Mcp-Name`.
3. Look through the tool's `inputSchema` for properties marked `x-mcp-header`, and read the value at each one's exact property path. If no value is there, the header is omitted.
4. Encode each value by the value encoding rules (string conversion, then Base64 where needed).
5. Add `Mcp-Param-{Name}: {Value}`.

For an `execute_sql` tool whose `region` property has `"x-mcp-header": "Region"`, her request gains:

```http
Mcp-Method: tools/call
Mcp-Name: execute_sql
Mcp-Param-Region: us-west1
```